A newsroom's C# tip-triage tool on `claude-opus-4-8` loads a reader's email into the conversation without sending it, then asks for an assessment. The request is declined, the editor asks more gently, and the email goes out again anyway.

This is how the SDK thread helper for message threads (beta, header `message-threads-2026-08-12`) treats staged messages. A message is staged when it's added without sending, through `thread.Append(...)` in C# and Go, `thread.append(...)` in Python, or `$thread->append(...)` in PHP, or when it's given at helper creation. After `stop_reason: "refusal"`, the helper takes back only the messages given to that call. Staged ones remain, and the next turn includes them in a new create request with the earlier conversation.

If the email itself led to the refusal, take `thread.Params`, remove that message, and start a new thread from the result.